"Where to Find Keys" is the closing list in the environment-variables reference of the Zoom plugin's virtual-agent skill, in Anthropic's knowledge-work-plugins repository. It states that Zoom Marketplace app credentials come from the OAuth app in Marketplace. It places the Virtual Agent campaign and entry settings in the AI Management area of the Zoom admin portal. A third item points to the Knowledge Base settings in AI Management for the knowledge base ID.